The Firebase plugin for Claude Code covers five areas of backend work on Google Firebase. Through it, a developer can work with Firestore databases, manage authentication users, deploy cloud functions, configure hosting and access storage. All five are reachable without leaving the development environment, because the plugin connects Claude Code to Firebase directly.